**What files does Claude Cowork need for an interview debrief, and where does the result end up?**

Gather three things in one folder on your machine: the scorecard export (or pasted interviewer feedback), the role's competency rubric and the interview plan. Then point Claude Cowork at that folder, which becomes its working folder. For example:

```
Hiring / Senior-PM-Growth / debrief
  scorecards-export-ARivera.csv
  competency-rubric.pdf
  interview-plan.docx
```

Cowork reads its inputs from the working folder and writes the debrief brief, the summary of where the panel agreed and split, back to that same folder. The finished brief sits next to the scorecards it was built from.